**If the analyzer proposes changing a harness file, does the next eval just run with it?**

It doesn't, provided that the file is listed in `_state.json.harness_paths`. The eval scaffold's runner hashes itself, any lockfile beside it or in the directory it runs from, and those listed files. It compares the result with the hash last recorded through `--approve-harness` and exits with code 2 on a mismatch. In `/claude-api hillclimb`, an edit suggested by the analyzer subagent is treated exactly like an accidental one: the following run is blocked until you have seen the diff and said OK. Running `--approve-harness` is your job, and an unattended round must never pass it. Files outside the hash don't trigger the stop.